A retiree holds a mix of individual shares, an exchange-traded fund and two mutual funds. He wants to see what each is worth today and how the prices have moved over past years, and he wonders whether a single connection for Claude can cover such different holdings.

The Alpha Vantage MCP Server, listed in the Claude marketplace, covers all three kinds. It provides real-time and historical stock prices, quotes and price history for any ticker, the short symbol that identifies a traded security. Its range spans stocks, ETFs, mutual funds, options, forex, commodities and global indices, so both his current values and his long-run history come from the same server. On the question of quality, the marketplace listing states that the server is "Licensed by major global exchanges for institutional-grade accuracy." That statement is the listing's own claim.